**Q: I'm new to administering Claude Code. Why would a plugin our organization ships end up running alongside the ones people install themselves?**

The README of Claude Code's sec-default mod describes when the engine leaves an organization's plugin in the `user` tier, the tier of person-installed plugins. A copy from a remote marketplace (git, GitHub, npm) is there in a session where it does not prove against its install record and no list names it, or where managed settings don't declare that marketplace. A plugin that a version list turns on is there too. Such a plugin runs among a person's plugins in the hook chain, not ahead of them. It keeps its tools only through the exemption at `tool.register` for ids that managed `enabledPlugins` turn on.